**Q: We're tuning a live chat product on the Claude API where speed matters as much as spend. Does that change which prompt edits come first?**

It does. In a latency-bound product, one where response time is the limiting concern, prompting that reduces output tokens rises in priority. Output tokens are a latency lever as well as a cost lever, and streamed tokens are directly perceived latency: the user waits through them as they arrive. One customer self-reported cutting output tokens by about 11% with quality flat or up, though that is a practitioner report and not a benchmark measurement. If you get there with a brevity cap, shorter replies are a quality tradeoff, so track median reply length too.